**I assumed patent AI tools like Solve Intelligence were still a niche thing with a handful of pilot firms, and that the AI makes the decisions. Is that right?**

Neither part matches what Anthropic's case study on Solve Intelligence reports. According to that study, more than 700 law firms and in-house teams use the product, and its users include thousands of patent attorneys. On the second point, the decisions stay with people. Claude takes on much of the heavy reading, searching, reasoning and drafting inside Solve Intelligence, and the attorney makes every call. The division of labor is meant to give attorneys their time back for professional judgment and for working with clients.